Craft brewers subscribe to a tool that is supposed to chart this season's hop harvest figures by region. Its developer has started pricing servers, assuming that any Python Claude writes for the charts will need a container the company runs.

A research agent on Claude Platform needs two declarations and no such container:

```json
{
  "tools": [
    { "type": "web_search_20260209", "name": "web_search" },
    { "type": "code_execution_20260521", "name": "code_execution" }
  ]
}
```

The web search tool finds the sources. The code execution tool handles analysis and synthesis: Claude writes Python to process the harvest numbers, put them in tables or visualize them. Code execution runs server-side, so the brewing tool has no client-side sandbox to manage.